Output from the Claude API that never came to match the developer's schema should be thrown away, and no tool should be executed from that response. An application therefore checks for this outcome before it uses the content or starts any tool execution. The Messages response identifies the situation in its `stop_reason` field, which explains why the model stopped generating, with the value `"schema_enforcement_failed"`.